Which workspace should Terraform use on Claude Models on Google Cloud (Anthropic managed)? The Default Workspace works, and so does one made in the Claude Console. A workspace made by the `anthropic_workspace` resource works too, provided that resource lives in a separate configuration. Whichever you pick, its ID goes in `workspace_id`, a required argument of the Anthropic provider block along with `google_cloud_project` and `platform = "google_cloud"`.

```hcl
provider "anthropic" {
  platform             = "google_cloud"
  workspace_id         = "wrkspc_01AbCdEf23GhIj"
  google_cloud_project = "my-project-id"
}
```